**Coming from chat-style APIs, I expected to pass a prompt somewhere on the agent object. How does a user's turn actually get into a running Claude Managed Agents session with the Java SDK?**

As an event on the session. Call `client.beta().sessions().events().send(...)` with two arguments: the session ID, then an `EventSendParams` object holding the event.

```java
client.beta().sessions().events().send(session.id(), EventSendParams.builder()
    .addEvent(BetaManagedAgentsUserMessageEventParams.builder()
        .addTextContent("List the failing tests")
        .build())
    .build());
```

Note that the first argument is `session.id()`, not the agent's ID. Timing matters too: have the session's event stream open before this call runs, because that stream carries only events that occur once it is open. The call lives in the SDK's beta namespace, hence `client.beta()`.